The `aws` extra of the `anthropic` Python package is what to install for `AnthropicAWS`, the beta client for Claude Platform on AWS. That client takes care of AWS Signature Version 4 (SigV4) signing, builds the base URL from the region, and handles the `anthropic-workspace-id` header. On macOS with Homebrew Python, or in another externally managed environment, pip can fail with a PEP 668 `externally-managed-environment` error, so create and activate a virtual environment before installing:

```bash
python3 -m venv .venv && source .venv/bin/activate
pip install -U "anthropic[aws]"
```